Anthropic Sandbox Runtime (srt) runs a resolved-address check on allowed hostnames before it makes a direct dial. The addresses that a hostname resolves to are compared with a denied set, so a permitted name cannot be pointed at loopback, at link-local addresses, at the host's own addresses or at an IP that the user listed in `deniedDomains`. The check has a boundary: connections that leave through `parentProxy` or `mitmProxy` rely on that proxy hop to perform the equivalent check.